**A tool of mine renders charts. I've been attaching each chart as a separate user message and purging old ones later. Would `file_id` solve the thinking breakage?**

Placement is the real fix. Purging media from earlier turns on the client is the `media_stripped` break of Claude API preserved thinking, which requires the history before a replayed thinking block to be unchanged.

Return each chart inside the `tool_result` of the tool that produced it. Server-side context editing can then clear the image later, and your code has no need to strip anything.

`file_id`, the reference to an uploaded file, has a narrower role in fixing this break: use it only for bytes that would otherwise drift between requests.